`mcp-client-2025-11-20` is the beta flag that the Claude API's MCP connector requires. The connector, which lets Claude call tools on a remote MCP server, is used through `client.beta.messages.create(...)`, and in Python the flag goes in the `betas` argument:

```python
betas=["mcp-client-2025-11-20"]
```

The Go SDK offers the flag as the typed constant `anthropic.AnthropicBetaMCPClient2025_11_20`. Go's older `...2025_04_04` constant is deprecated.